A configuration error while constructing the beta browser toolset in the Claude Python or TypeScript SDK can come from switching on script execution or file uploads with no approval callback. The SDK leaves those two actions off by default and won't build a toolset that enables even one of them unless an approval function comes with it. The two members involved are `javascript_exec` and `file_upload`, and the option the constructor is looking for is `confirm`.